**Telling users about a gateway budget, before and after they reach it**

An administrator whose LLM gateway caps spending usually wants users to know why they were stopped, and to have some warning first. Three things are possible when those users work in Claude Desktop. Ahead of the limit, users can be shown their limits or be given a warning that the administrator wrote. At the limit itself, the gateway's own message can appear in Claude Desktop for the person who was blocked.